All kinds of response content share one flattened struct in the Claude Go SDK, so a loop over `resp.Content` sees the same static type, `ContentBlockUnion`, for prose and for tool calls alike. Sorting them takes a step that recovers the real variant. Prose turns out to be an `anthropic.TextBlock` with its string in `.Text`, and a tool call turns out to be an `anthropic.ToolUseBlock`. That step is `block.AsAny()`, followed by a type assertion or a type switch.

```go
switch variant := block.AsAny().(type) {
case anthropic.TextBlock:
    fmt.Println(variant.Text)
case anthropic.ToolUseBlock:
    // a tool call; run it only on a tool_use stop
}
```